# Letter to a new teammate: how we get the EFS eligibility list

Welcome aboard. You asked where the eligibility list for Enterprise Frontier Safeguards (EFS) lives in the Claude Console. It isn't there, because the Console has no download for it. We fetch it with the API on Claude Platform, match our customers against it, and mark the ones we find eligible.

Before you run anything, update your client SDK or the `ant` CLI to the latest version. The samples for the list and for marking customers need it, so an update comes ahead of any other troubleshooting.

If the request for the newest list version returns a 404, or the `data` list comes back empty, check three things:

- The credential must not come from our internal organization.
- Our organization must be approved to offer EFS.
- Our organization must have accepted the EFS terms. Approval and accepted terms are both required.

When the error remains, or the list is empty, ask our Anthropic account team. They can also help if we can't use the API at all: they send the list, and every new version of it, as a CSV file with that version's ID. A 403 on a request that marks a customer goes to them too.

Two more jobs can push you to the API. If the **Eligibility list version** control is missing, the Console can't record a list match, so mark a customer you found on the list through the API. If **Add user profile** is missing, create the user profile with the API.

All of this assumes that we do the marking. On platforms whose customers apply to Anthropic directly, that 404 and that 403 are expected and need no fix.